A consulting engineer adds a design option to a client's comparison table, copying in a mass and a volume without noting where the numbers came from. That option cannot be scored until she fixes it. In the claude-for-manufacturing plugin (GitHub repository anthropics/claude-plugins-official), each row of a variant manifest, the list of design variants read by the `trade-study-report` skill, requires a `source_ref` saying where its values came from. The contract's worked example uses:

```yaml
source_ref: "design-space-explore/2026-09-08/TS-2026-014"
```

If `source_ref` is absent, `trade-study-report` blocks that row, because every score must cite its source and an unsourced property cannot be scored. This is the one blocking situation in the contract's missing-behavior table, and it applies to that row.